Where a review runs is one way to choose among Claude's five code review options, along with what triggers the review and who is eligible. Anthropic infrastructure hosts Code Review, for Team and Enterprise organizations on GitHub. Your Claude Code session runs `/code-review`. A cloud sandbox runs Ultrareview. Your CI runners handle Claude in GitHub Actions or GitLab CI/CD. A reviewer that you write as a subagent or skill works wherever you run Claude Code.